**Agent Proxy and the Claude Tag BigQuery key**

Agent Proxy is the component that handles the credential for the Claude Tag BigQuery connector. It holds the service-account key that the admin uploaded, exchanges that key for an access token, and injects the token at the network boundary. Neither the model nor the sandbox is given the key.